A podcast network's chat bot announces "plugin changed" whenever a Claude plugin's timestamp advances. It stayed quiet when a late scan verdict arrived, then spoke up on a day when nobody uploaded anything.

Both events match how the Claude Enterprise Plugins API defines `updated_at`. The field moves when the served version (the one members get) changes, when the plugin becomes pinned, and normally when a new version is stored. Pinning, which can explain an announcement with no upload, shows in `served_version_pinned`: `false` until the plugin is pinned and `true` from then on.

Installation settings, shares, and a change to `content_scan` alone leave `updated_at` untouched. A waiting version moves it on becoming served, and not necessarily on being stored. The bot can catch the gaps by saving `content_scan` and `latest_version_id` on each run and comparing them with the previous values.